"Owner," in the context of Claude Enterprise MCP tunnels, covers two roles: a member who holds the Owner role and a member who holds the Primary Owner role. MCP tunnels connect private Model Context Protocol (MCP) servers to claude.ai. Once Anthropic has given the organization access to them, an Owner finds **Tunnels** listed in **Organization settings**, which is the place where tunnels and their tokens are created.